A web handler written in Rust receives a PDF in a request body and wants to pass it to Claude's Files API. The contents are already in a variable, so the upload can be built straight from memory. It needs three things: the bytes, a filename, and a media type such as `application/pdf`. The Anthropic Rust SDK constructor for this case is `Upload::from_bytes`, which accepts the bytes and then the filename, with `.content_type(...)` chained after it:

```rust
let upload = Upload::from_bytes(bytes, "report.pdf").content_type("application/pdf");
```